At a food delivery company, an Owner is dealing with an exposed connect token for the MCP tunnel that links Claude Enterprise to the dispatch system. He selects **Revoke** in the token's three-dot menu on the tunnel's page, and it fails. He needs to know how many attempts to make before trying something else.

The leak response sets the limit at two. If the revoke fails twice, move to the response for a compromised MCP tunnel.

Suppose the second attempt works. A colleague suggests pausing until the connections already opened with that token have closed. The procedure says otherwise: after a successful revoke, continue, and don't wait for a connect token's open connections to end. The Owner and the engineer go straight to checking the tunnel's certificates and tokens, and then to deploying new connect tokens for each cluster or host that used the leaked one.